**Q: How does the Zoom plugin's S2S OAuth example run the app and Redis together under Docker Compose, and where do the Zoom credentials come from?**

The Server-to-Server OAuth with Redis example in the partner-built Zoom plugin (anthropics/knowledge-work-plugins) defines two services in a version '3.8' `docker-compose.yml`:

```yaml
version: '3.8'
services:
  redis:
    image: redis:7-alpine
    ports:
      - "6379:6379"
  
  app:
    build: .
    ports:
      - "8080:8080"
    environment:
      - ZOOM_ACCOUNT_ID=${ZOOM_ACCOUNT_ID}
      - ZOOM_CLIENT_ID=${ZOOM_CLIENT_ID}
      - ZOOM_CLIENT_SECRET=${ZOOM_CLIENT_SECRET}
      - REDIS_URL=redis://redis:6379
    depends_on:
      - redis
```

The `redis` service uses the `redis:7-alpine` image on port 6379. The `app` service is built from `.`, is published on port 8080 and `depends_on` redis. Its three Zoom values, `ZOOM_ACCOUNT_ID`, `ZOOM_CLIENT_ID` and `ZOOM_CLIENT_SECRET`, are passed in from the environment, while `REDIS_URL` is set directly in the file to `redis://redis:6379`.